**In the 00-warmup breakout of Anthropic's agent-sdk-workshop, I've already pulled memory out of the tool list. What do I change next to get back to the guided demo's Stage 1?**

Empty out `SUBAGENTS`, the list of sub-agents that the company-briefing agent is given, and then re-run the breakout:

```bash
./workshop breakout 00-warmup
```

The result is meant to match what you saw in Stage 1 of the guided demo. Order matters for the comparison. The exercise begins with tools, subagents and memory all on (Stage 3). Removing `"memory"` from `TOOL_CATEGORIES` comes second and is meant to give Stage 2. Clearing `SUBAGENTS` is the step after that, so leave `"memory"` out of `TOOL_CATEGORIES` while you do it.